**Asking about investments in ordinary sentences**

Devon is a long-haul truck driver who invests through Questrade and reviews his account at rest stops. He would prefer to type a plain question, such as what he currently holds, and then talk over an idea for a trade.

The Questrade MCP server is built for this kind of use. It is the server behind the Questrade plugin in the Claude marketplace. According to its listing, the server "gives Claude a natural-language interface to your Questrade brokerage account," meaning the user works in everyday language. The listing describes three activities, all done through conversation: reading the portfolio, getting live market data, and discussing potential trades.

Devon could therefore ask Claude about his portfolio, request live market data, and discuss a trade he is considering. He adds the plugin with the "Add to Claude" button on its marketplace page.